Going from an existing environment to a running Claude Managed Agents session takes two awaited TypeScript calls: one defines a reusable agent on `claude-opus-5-6` with both web tools off, and the other opens a session that points at it.

```typescript
// setup, once
const agent = await client.beta.agents.create({
  name: "Coding Assistant",
  model: "claude-opus-5-6",
  tools: [{
    type: "agent_toolset_20260401",
    default_config: { enabled: true, permission_policy: { type: "auto" } },
    configs: [{ name: "web_fetch", enabled: false }, { name: "web_search", enabled: false }],
  }],
});

// start a session
const session = await client.beta.sessions.create({
  agent: { type: "agent", id: agent.id, version: agent.version },
  environment_id: environment.id,
  async_tools: { type: "enabled" },
});
```

If a call pauses under the `auto` policy while nobody is watching, the answer is `deny`. Production code keeps `client.beta.agents.create` out of the request path and calls `client.beta.sessions.create` with the stored ID.